# Worked example: sorting three notes after building an MCP App

A developer has finished a small TypeScript UI with MCP Apps, the Model Context Protocol (MCP) extension for interactive UI applications. The core of the module looks like this:

```typescript
import { App } from "@modelcontextprotocol/ext-apps";

const app = new App({ name: "Get Time App", version: "1.0.0" });
app.connect();

const result = await app.callServerTool({
  name: "get-time",
  arguments: {},
});
```

Here `app.connect()` establishes communication with the host, and `app.callServerTool()` calls a tool on the server. Three notes are left over from the work, and each has a different destination.

**Note 1: "How does the `App` class open a URL?"** This is a lookup and needs no report. The `App` class provides methods for opening URLs, for logging and for updating the model's context. The developer turns to https://apps.extensions.modelcontextprotocol.io/api/, the MCP Apps API documentation, which gives the full SDK reference and API details.

**Note 2: a problem met during testing, plus an idea that would improve MCP Apps.** Both halves belong in the issue tracker. Problems and improvement ideas alike are submitted by opening an issue on the ext-apps GitHub repository at https://github.com/modelcontextprotocol/ext-apps/issues.

**Note 3: "Where should this extension go next?"** The question concerns MCP Apps as a whole. Broader talk about the extension's direction is held in GitHub Discussions, so the developer joins the conversation at https://github.com/modelcontextprotocol/ext-apps/discussions and leaves the issue tracker for the specific items in note 2.